The `tools` list in `quickstart-agent.md`, the agent file for getting started with self-hosted Claude Managed Agents, has a single entry:

```yaml
tools:
  - type: agent_toolset_20260401
```

An agent created from this file has the built-in tools and runs them without asking you first. On the Docker Compose stack, which is meant for development, agent tools run in containers on the Docker host, so use a machine that holds nothing you need to protect.